**Q: Quick check on enterprise-search: if one of our connected tools is down, Claude should still search the others and tell me something was missed, right?**

Yes, that is the instruction. The search-strategy skill in the enterprise-search plugin (anthropics/knowledge-work-plugins) covers an unavailable source, meaning a connected tool such as chat, email or the wiki, with three steps: "Skip it, search remaining sources, note the gap". If the wiki could not be reached, for instance, Claude would be expected to leave it out, run the searches against the other connected tools, and mention that the wiki was not covered. An unavailable source is one of four fallback cases that the skill defines.